# Troubleshooting: values that look wrong in a Create Deployment response (Claude API, Managed Agents beta)

**"My budget says 2500. Is that $2,500?"**
No. A deployment's budget has this shape:

```json
"budget": {"type": "limit", "max_list_cost": {"amount": "2500", "currency": "USD"}}
```

The `amount` is a string denominated in cents, so the ceiling applied to each session here is $25. Divide by 100 before displaying dollars.

**"I scheduled 9:00, but upcoming runs say 16:00."**
The `schedule` in the response returns your `expression`, `timezone` and `type`, then adds `last_run_at` and `upcoming_runs_at`. The sample gives those timestamps in UTC. For `0 9 * * 1-5` in `America/Los_Angeles`, it lists `2026-03-17T16:00:00Z` and `2026-03-18T16:00:00Z`, which are 9:00 local time.

**"I stored the wrong ID."**
Several IDs appear in one response, and the prefix reveals each kind:

- `depl_` marks the deployment itself, in the top-level `id`, for example `depl_011CZkZcDH3vPqd7xnEfwTai`.
- `agent_` marks the agent.
- `env_` marks the environment.
- `vlt_` marks a vault listed in `vault_ids`, for example `vlt_011CZkZDLs7fYzm1hXNPeRjv`.

**"My parser drops fields."**
A 200 response from `POST /v1/deployments` has `"type": "deployment"`. Besides `id` and `type`, the sample includes `agent`, `archived_at`, `async_tools`, `budget`, `created_at`, `description`, `environment_id`, `initial_events`, `metadata`, `name`, `paused_reason`, `resources`, `schedule`, `status`, `updated_at` and `vault_ids`. Treat `budget` as optional, because it is absent when no budget is set, and allow `schedule` to be null, which means the deployment is manual-only.